A developer has finished a small demo and wants to submit it to Anthropic's GitHub repository anthropics/claude-code-playground. She opens the pull request template, sees a handful of checkboxes, and wonders whether ticking those is all that is expected of her.

It is not. The pull request template carries only a short version of the checks. The full list is the pre-flight checklist in `_template/PREFLIGHT.md`, and contributors work through it for every entry before opening a pull request. An entry is a folder with its own README, copied from `_template/README.md`.

She reads each item in `_template/PREFLIGHT.md` against her folder. On one item her honest answer is "probably". The checklist covers that case directly: "If any item is not a clear yes, stop and ask." She holds the pull request and asks first.